Wen, a computer science student, wants Claude for Desktop to fetch storm alerts for a class project. He has an empty terminal, knows TypeScript, and can't tell which packages to install.

What he needs is a Model Context Protocol (MCP) server, a program that offers callable tools to a host application. With Node.js 24 or higher and the TypeScript MCP SDK 2.0.0 or higher, the MCP weather server quickstart sets up the project on macOS or Linux like this:

```bash
mkdir weather
cd weather
npm init -y
npm install @modelcontextprotocol/server zod
npm install -D @types/node typescript
mkdir src
touch src/index.ts
```

`@modelcontextprotocol/server` and `zod` are regular dependencies, while `@types/node` and `typescript` are dev dependencies, hence the `-D` flag. In Windows PowerShell the npm commands are identical, but he would use `md weather`, `md src` and `new-item src\index.ts`. The server code goes in `src/index.ts`.